**Claude isn't researching even though the feature is on**

Sometimes a Pro, Max, Team, or Enterprise user has enabled Claude's in-depth search feature, yet Claude shows no sign of investigating the question. A direct request can steer it. Begin the message with "Claude, please use the research tool to…" and then describe what should be investigated. That wording prompts Claude to use Research, the feature in which it runs multiple searches that build on each other and which only functions while web search is turned on.